Claude's monthly recap, a summary of how a user works with Claude each month, is offered on four plans: Free, Pro, Max, and Ultra. On each of these plans, memory must be turned on for the recap to be available. Team and Enterprise plans do not have the recap. Anthropic's changelog entry also noted that the feature was rolling out and might not yet be on every account.